Kwame, a research software engineer, set up a daily data check last month. The project has slowed down, and now he wants to start the check only when he chooses. The summary text on the job is also vaguer than he likes. He is thinking about deleting it and starting over.

A scheduled task in Claude Code Desktop can be changed in place. On the task's detail page, the pencil icon opens the **Edit** form. There Kwame can:

- change the **Description** that Desktop filled in from his instructions
- select **Worktree**, which gives each run its own isolated Git worktree and is available when the folder is a Git repository
- switch the schedule to **Manual** or **Custom**

He rewrites the description and picks **Manual**, so the task has no schedule and runs only when he clicks **Run now**.